**Giving a Managed Agents session a task from Rust**

To tell an agent what to do in a Claude Managed Agents session (beta), a Rust client wraps the text in a user message event and sends it to that session. The constructor for the event is `BetaManagedAgentsEventParams::user_message`. The request pairs it with the session's ID in `EventSendParams`, and `events.send` submits it. A small closure saves repeating the builder for every event.

```rust
use anthropic::types::beta::sessions::events::{
    BetaManagedAgentsEventParams as UserEvent, EventSendParams,
};

let events = client.beta().sessions().events();
let send = |event: UserEvent| {
    events.send(EventSendParams::builder().session_id(&session.id).events([event]).build())
};
send(UserEvent::user_message("Write a script that prints the first 20 primes")).await?;
```